**Starting without a database, scaling later**

A developer can try building a knowledge graph with Claude without setting up any database, because the whole example can live in memory in Python, with `networkx` among the imports. Should the graph need to scale, Neo4j, Neptune or a Postgres adjacency table can take over, and the techniques carry across directly. This in-memory starting point is the design of "Knowledge graph construction with Claude", a guide in the Claude Cookbook.